The general counsel at one company forbids any mention of rivals in advertising, while a peer elsewhere permits it when the data holds up. She wonders whether an automated copy review can follow her house rule instead of a generic one.

The marketing-claims-review skill, in the product-legal plugin of Anthropic's claude-for-legal repository, is written to do so. It tells Claude to apply the comparative claims policy stored in the plugin's configuration file:

```
~/.claude/plugins/config/claude-for-legal/product-legal/CLAUDE.md
```

Comparative claims are statements that name or imply a competitor. If the policy in that file says they are "never" allowed, the instruction is to flag all of them. If it says "allowed with substantiation", the instruction is to check for the substantiation, the evidence that backs the comparison. The policy lives under the file's `## Marketing claims` heading.